The coding agent for a recipe-sharing site has a reviewer and a test writer to delegate to, but neither can take over actual development. When a request includes a self-contained rewrite of the shopping-list export, the developer opens a second session by hand with the same agent.

A multiagent session in Claude Managed Agents (beta) removes that workaround. Adding `{"type": "self"}` next to the specialist IDs in `subagents.predefined_agents` lets the lead spawn a copy of itself, for example to own one independent code change. In the Python SDK, this block sits inside the lead's `multiagent={"type": "multiagent_20261001", ...}` argument:

```python
"subagents": {"type": "enabled",
              "predefined_agents": [reviewer.id, test_writer.id, {"type": "self"}],
              "inline_agents": {"type": "disabled"}}
```

The copy runs in its own thread, with a separate conversation history and the same filesystem, so its task needs a full brief. The `self` entry is listed under the lead's own name, and the lead's `description` can say "A copy can be spawned to own one independent change." No agent should be named `self`.